Five items make up a concrete fix proposal: what to change, where, the expected effect, how to verify it and how to undo it. Such a proposal accompanies each confirmed finding. After Claude or a person applies it, the same signal is checked again and a before/after is shown, and in cases where Claude is unable to act, people receive the exact steps along with who could run them. This fix-oriented approach is what the claude-tag-oncall plugin for @Claude Tag in Slack prescribes.